### A copy-and-paste hazard in custom tool replies

Copying one reply dictionary to build the other is an easy way to end up with the wrong key in Claude Managed Agents Python code. When a custom tool call with the ID `sevt_abc123` needs approval, that same value appears in both replies, under a different field each time. The approval decision is written as `{"type": "user.tool_confirmation", "tool_use_id": "sevt_abc123", "result": "allow"}`. The tool's output goes in a `user.custom_tool_result` event, where the ID of the `agent.custom_tool_use` event sits under `custom_tool_use_id`.